Sahil Lavingia, Gumroad's founder and CEO, approached AI cautiously at first. "I was concerned about its potential impact on creative industries," he says in Anthropic's Gumroad case study. His view shifted once he discovered what Claude could do: "Seeing how Claude enhances productivity without replacing human creativity changed my perspective." Gumroad went on to choose Claude 3.5 Sonnet for its coding work.